# Design note: what belongs in an MCP server's prompts

**Background.** In the Model Context Protocol (MCP), a server can publish prompts, each one a set of user and assistant messages for an MCP client to use. The standard for them is that they are high quality, well-tested, and relevant to what the server as a whole is for.

**Purpose of a prompt.** Prompts connect predefined functionality with dynamic user needs. The fixed part gives Claude a structured place to begin a complex task, and parameterization lets the same prompt serve many requests.

**How users meet a prompt.** The example Python command-line client from the Building with the Claude API course, started with `uv run main.py`, lists the available MCP prompts as commands when the user types a forward slash. Entering `/format plan.md` runs the "format" prompt, which rewrites the contents of a document in Markdown format. The formatting instructions are the predefined part, and `plan.md` is the part that the user supplies.

**Design rules.** Five practices apply when creating prompts for an MCP server:

- **Relevance.** Make each prompt relevant to the server's purpose.
- **Testing.** Test each prompt thoroughly before deployment.
- **Wording.** Use instructions that are clear and specific.
- **Tools.** Design each prompt to work well with the tools that are available.
- **Arguments.** Consider what users will need to provide. For "format", that is the document to format.

**Applying the rules to a new prompt.** Write down the task that the prompt starts, confirm that the task fits the server, and separate what stays the same on every run from what changes. The unchanging instructions become the messages, and the changing values become parameters.